**New to Managed Agents. What can actually happen to a tool call when the policy is `auto`?**

One of three things. Under the `auto` permission policy in Claude Managed Agents (beta), the server examines the call before it runs, and then:

- **Allows it** if it determines that the call is safe. This matches `always_allow`, the policy under which calls run unchecked.
- **Denies it** if it evaluates the call as high-risk.
- **Pauses it for your approval** if it reaches no determination. The call waits exactly as it would under `always_ask`, the policy that holds each call for your confirmation.

Your application therefore still needs to handle confirmation requests when it uses `auto`, since the third outcome leaves the call waiting on you.